`ZOOM_ACCESS_TOKEN` and `ZOOM_REFRESH_TOKEN` are listed as runtime-only values in the Team Chat environment variable reference of the partner-built Zoom plugin, which is part of Anthropic's knowledge-work-plugins repository. They appear under their own heading and are not among the six standard `.env` keys that the reference tabulates for a Zoom Team Chat app.

```
ZOOM_ACCESS_TOKEN
ZOOM_REFRESH_TOKEN
```